A small game studio protects its main branch but has never set rules on its long-lived release branches. Owen, the technical director, assumes the vendor of the studio's pull request agent blocks risky Git operations everywhere, so he sees no reason to add any.

With PR Steward in an Anthropic-hosted environment, that assumption leaves a gap. Anthropic's service allows requests such as these from a PR Steward session:

* Merging, turning on auto-merge, and force-pushing
* Pushing to a branch other than the pull request's
* Dismissing a review

Teams control these requests with GitHub's branch rules, and that control exists only on branches that have rules. Commands that merge, turn on auto-merge, or force-push do meet two checks first, but a command written another way can pass both. Owen needs branch rules on the release branches too if he wants GitHub to restrict these requests there.